People posting in an IT help channel may simply write their question and never type @Claude. A team that wants each of those new requests answered anyway, with the response placed in the request's own thread, needs Claude to act on untagged messages. Claude Tag, Anthropic's product for adding Claude to a channel, does this when proactive replies are on. The untagged responses depend on that feature being enabled.